**Handover letter: why our model list changed in 2025**

Priya,

You asked why the git history of our Claude API routing file is so busy between July and October 2025. Here is the background.

The first deletion followed July 21, 2025, when Anthropic retired Claude 2.0, Claude 2.1, and Claude Sonnet 3. Retirement meant that every request to those models came back as an error, so we removed all three entries.

Two more entries left on a schedule. On August 13, Anthropic announced the deprecation of both Claude Sonnet 3.5 models, `claude-3-5-sonnet-20240620` and `claude-3-5-sonnet-20241022`. The announcement set their retirement for October 28, 2025. The recommended destination, for improved performance and capabilities, was Claude Sonnet 4.5 (`claude-sonnet-4-5-20250929`), and our summarizer moved there before the deadline.

You will also find a commit that strips a sampling parameter. Claude Opus 4.1 launched on August 5 as an incremental update to Claude Opus 4, and it let a request specify `temperature` or `top_p`, never both. Our shared defaults set the pair, so the Opus 4.1 route kept `temperature` only.

Some changes left no commit at all. Claude API rate limits went up for Claude Sonnet 4 on July 17 and for Claude Opus 4 on July 24. We had usage tier 1–4 rate limits, and for such customers the increases took effect at once with no action needed. On August 26 the limits on Claude Sonnet 4's 1M token context window on the Claude API were raised too.

Tomás